**Undoing file changes after the agent run is over (Claude Agent SDK)**

Suppose the agent has finished and only then do you decide to restore its edits. File checkpoints belong to the session that produced them, so you resume that session, which means storing its ID during the original run along with the checkpoint UUID. The value is `message.session_id`. In the Python SDK, check for the result message inside the response loop:

```python
if isinstance(message, ResultMessage):
    session_id = message.session_id
```

The TypeScript SDK loop tests for the property instead:

```typescript
if ("session_id" in message) {
  sessionId = message.session_id;
}
```